Months ago, a security analyst at a law firm approved a community-written add-on for the lawyers' Claude setup. A new version is now out, and Kofi worries that its author could have slipped something harmful into it. A partner also asks him what else has been added.

The `legal-builder-hub` plugin in Anthropic's Claude for Legal repository addresses both concerns. Every install of a community skill gets a security review made up of a hidden-content scan, injection detection and a structural trust check. The plugin then re-scans at update, and the README says that this catches a skill that was clean at v1.0 and poisoned at v1.1.

For the partner's question, Kofi turns to the install log. It is an auditable record of what is installed, from where, under what license and with what review verdict.